**Unrecognized server-sent events in the Ruby client**

Ruby code that consumes server-sent events from the Anthropic API may be handed an event with a name the SDK does not recognize, because the Anthropic Ruby SDK started yielding such events on 2026-10-20. On that date pages of analytics reports also gained the fields `has_more` and `data_refreshed_at`. Both changes shipped in the release numbered 1.81.0.